**Tutorial: from listing event types to routing content in a Claude stream (Python SDK, Claude Opus 5.6)**

A streamed response from the Claude API is a series of events, each labelled by `event.type`. This tutorial first looks at the labels and then acts on them. In both steps `client` is an Anthropic Python SDK client.

**Step 1: look.** Passing `stream=True` to `messages.create()` returns the raw event iterator, which makes a short probe:

```python
for event in client.messages.create(
    model="claude-opus-5-6",
    max_tokens=64000,
    messages=[{"role": "user", "content": "Write a story"}],
    stream=True,
):
    print(event.type)
```

One type name prints per event. This form suits code that needs raw events only and wants lower memory use. It also leaves the SDK doing no final-message accumulation, so nothing assembled is waiting after the loop.

**Step 2: route.** Claude may return text, thinking blocks or tool use, and a program should handle each appropriately. The pattern is `for event in stream:` inside a `client.messages.stream(...)` block, with a branch on `event.type`. The version below handles the text case:

```python
with client.messages.stream(
    model="claude-opus-5-6",
    max_tokens=64000,
    messages=[{"role": "user", "content": "Write a story"}]
) as stream:
    for event in stream:
        if event.type == "content_block_start":
            if event.content_block.type == "text":
                print("\n[Response:]")
        elif event.type == "content_block_delta":
            if event.delta.type == "text_delta":
                print(event.delta.text, end="", flush=True)
```

Two different fields are checked. On the start event, `event.content_block.type` equal to `"text"` announces that a text block is opening. On a delta event, which carries a piece of content, `event.delta.type` equal to `"text_delta"` signals that the characters are in `event.delta.text`. Events for thinking blocks and tool use fall through this loop untouched until branches are added for them.